A teacher planning an English Language Arts or Science lesson is not meant to see a summary of lookup results in chat. The only trace of the Learning Commons Knowledge Graph findings there should be a single line in the draft that reads the standard back. The lookups themselves come first, one after another, ahead of any drafting, and leaving them out when the graph is connected counts as a critical failure. These instructions for Claude come from `learning-commons-kg.md` in the `k12-lesson-plan-creation` skill of Anthropic's k12-teacher-skills repository.